Reconciliation in Claude for Government is the pass that applies each push from the identity provider to the user list. It also runs after mapping changes: adding or removing a group mapping, which ties a directory group to a seat tier or role, starts a full reconciliation. Existing users are then re-evaluated without waiting for the identity provider's next sync. In a very large directory, a full reconciliation can take hours.